Wider review is what separates a breaking or fundamental change to the Model Context Protocol (MCP) specification from an additive one. Both kinds start with working group consensus and then go to the Core Maintainers for approval, but only the breaking or fundamental kind carries the extra review. Core Maintainers must also approve any scope expansion. These authority levels come from the charter of the MCP Transports Working Group.